A furniture retailer's developer, Elias, began with a simple prompt asking shoppers to choose one of three finishes. The catalogue team now wants a searchable list of hundreds of fabrics with previews, and the simple form no longer fits.

His first version used elicitation, the Model Context Protocol (MCP) feature in which a server sends a flat JSON schema and the host renders a native form. The `build-mcp-server` skill in Anthropic's mcp-server-dev plugin says when to move beyond it. It advises escalating to widgets from the `build-mcp-app` skill when a tool needs nested or complex data, scrollable or searchable lists, visual previews, or live updates. These widgets are interactive interfaces rendered inline in chat, iframe-based and dependent on `@modelcontextprotocol/ext-apps`. Elias's fabric picker meets two of the four conditions, a searchable list and visual previews, so `build-mcp-app` is his next step.